**Q: How does the AI inventory skill in claude-for-legal decide which EU AI Act risk level a system gets?**

The `/ai-inventory` skill in the ai-governance-legal plugin (GitHub repository anthropics/claude-for-legal) assigns the risk tier in Step 2 of its classification walk-through. The step opens with one question: "What does the system do, and does the use case fall into a regulated category?" The skill then tells Claude to check five categories in a fixed order:

- A. Article 5 prohibited practices
- B. Annex III high-risk areas
- C. GPAI (general-purpose AI)
- D. Limited risk
- E. Minimal risk, which is everything else

The Article 5, Annex III and GPAI checks each carry a tag telling the lawyer to verify them against the current AI Act text.